An on-call engineer at a veterinary scheduling vendor is paged about a line copied from the transcript exporter's log, with no URL attached: "This page of the session's transcript is too large to read, and retrying will not help." She needs to know which call produced it.

The line belongs to Claude's Compliance API. It is a 400 response of type `invalid_request_error` from `GET /v1/compliance/apps/sessions/local/{session_id}/messages`, the endpoint that returns messages for local sessions, meaning sessions that run on users' machines. A page of a very large session can trigger it.

The rest of the message gives the remedy for anyone reading newest first (`order=desc`): fetch the session oldest first by leaving out both `order` and `page`, then follow `next_page` from each response. Resending the failed request is not a fix.